The Elastic Cloud Serverless plugin for Claude includes five search, document and index tools: `platform_core_search`, `platform_core_get_document_by_id`, `platform_core_list_indices`, `platform_core_index_explorer` and `platform_core_get_index_mapping`. Its Claude marketplace listing also shows `platform_core_list_inference_endpoints` and `platform_core_product_documentation`. All seven of these tools share the `platform_core_` prefix, and the plugin as a whole connects Claude to a user's Elastic Cloud Serverless project.